A warning naming an agent at the top of a resumed Claude Code background session's transcript means that agent no longer exists, so the session is now running with the default tools. Normally the agent and its tool restrictions come back on resume or restart. Because the session's own directory is searched first when that workspace is trusted, resuming from elsewhere still finds an agent scoped to the project. These rules apply to background sessions (managed in agent view, a research preview) that were launched with a subagent via `--agent` and `--bg`.